**The cheaper model that needed more rounds**

A subscription-box founder asks a smaller Claude model why customers left last quarter. It finds patterns but overlooks a mid-quarter pricing change that skews the analysis, so she has to clarify and request revisions. She chose it because it is cheaper per token, the small unit of text Claude processes.

The more useful measure is cost per completed task, which can differ significantly from cost per token. A frontier model that solves a difficult problem efficiently often costs less per task than a smaller model that struggles, even at a higher per-token price. Its better judgment directs tokens toward what matters, making one careful pass more likely, with fewer follow-ups and redirections.

In Claude Chat or Cowork, she could try a frontier model with effort, the setting for how thoroughly Claude works, at medium.